A volunteer building a scheduling bot for an amateur choir has one server address receiving everything from Zoom Team Chat. Messages to the bot and button presses arrive at the same place, and her code treats them alike.

Zoom's `chatbot-nodejs-quickstart` separates them in its webhook handler, the function that receives Zoom's event requests. The Zoom plugin's Team Chat samples reference, in Anthropic's `knowledge-work-plugins` repository, shows the pattern. The handler first calls `verifyZoomWebhookSignature(req)`, before touching any data. It then reads `event` and `payload` from `req.body` and switches on the event name: `bot_notification` goes to a bot-notification handler, and `interactive_message_actions` goes to a button-click handler.

```javascript
async function handleZoomWebhook(req, res) {
  verifyZoomWebhookSignature(req);
  
  const { event, payload } = req.body;
  
  switch (event) {
    case 'bot_notification':
      return handleBotNotification(payload, res);
    case 'interactive_message_actions':
      return handleButtonClick(payload, res);
    // ... more cases
  }
}
```

Further event types become further cases in the same switch.